**Which port does the Claude Desktop helper open on the remote host? Could another user on a shared box talk to it?**

It opens none. The helper that Claude Desktop installs for SSH sessions doesn't listen on any network port, although Claude Code and the programs it starts can. Desktop communicates with the helper through the user's SSH connection, using the Unix socket `rpc.sock` under `~/.claude/remote/run/`.

On a Linux or macOS machine, other users can't connect to that socket, since the socket has mode 600 and the folder containing it has mode 700. Root is the exception and isn't kept out by those permissions.